Open-ended frontend and design briefs might lead Claude Sonnet 5 to settle into one consistent house style. That look can suit some briefs well while fitting poorly on dashboards, dev tools, fintech, healthcare, or enterprise apps. Vague corrections rarely bring variety: telling Claude Sonnet 5 "don't use that color" or "make it clean and minimal" tends to move it to another fixed palette. Developers generating interfaces through the Claude API should not count on such generic instructions to diversify the results.